The `/kb-article` skill, in the customer-support plugin of Anthropic's knowledge-work-plugins repository, sets three upkeep rules for known issue articles, which document a bug or limitation with a workaround. The status must be kept current; the skill's reasoning is that "nothing erodes trust faster than a stale known issue article". When the fix ships, the article is updated and marked as resolved. After resolution, it stays live for 30 days for customers who are still searching the old symptoms.